**Three nf-core pipelines supported in Claude Code, with room to expand**

Three nf-core pipelines (rnaseq, sarek and atacseq) are covered so far by a prototype showing how nf-core bioinformatics pipelines can be brought into Claude Code for automated analysis. Extending coverage to the full nf-core set is something the prototype is meant to enable the community to do. That is how the disclaimer of the nextflow-development skill, part of the bio-research plugin in Anthropic's knowledge-work-plugins repository, presents its scope.